**Ten connectors, one client ID**

As many as 10 connectors can travel with an OAuth app when you publish it for signing in with Claude, a beta service, provided that their servers use that app's client ID. Each one needs testing beforehand. The Claude Console sends the app first and the connectors right after it. When the app turns **Active**, reveal the sign-in button to all visitors, then review the connectors one by one, because Anthropic can approve the app and still not approve a connector. The selection happens under **Include your connectors**.